**Keys that go after `#` in a Claude for M365 manifest URL**

`gateway_token`, `azure_api_key`, `google_client_secret`, `otlp_headers`, `inference_headers`, and `mcp_servers` must be placed after `#`, never after `?`, when a manifest for the Claude for M365 add-ins keeps its configuration in the URL. The part after `?` is the query string, which the browser sends to the server on every load and which request logs record. The part after `#` is the fragment, which stays in the browser. If one of these keys arrives in the query string, the add-in warns in the console, and from October 19, 2026 it ignores the key there.